**How long does an email invite to a Claude artifact stay valid, and is there a cap on how many I can send?**

A pending invitation to a Claude artifact expires after 30 days. Once the person accepts it, the invitation doesn't expire.

The cap is 50 people from outside your organization per artifact, and both pending and accepted invitations count toward it. An artifact with 35 accepted invitations and 15 unanswered ones has reached the limit.

Invitation emails are in English. Inviting specific people by email is a beta feature on the Pro, Max, Ultra, Team, and Enterprise plans.